A lawn-care company wants a quoting tool that reads a property description and works out a seasonal treatment plan. The owner asked for the price of one typical quote, broken into parts, to see where the money goes.

Take a Claude API call to Claude Opus 5.5 with thinking, meaning that Claude reasons before it answers. The rates in USD are $4 per million input tokens and $20 per million output tokens. Suppose the prompt is 2,000 tokens, the thinking runs to 3,000 tokens, and the plan is 500 tokens.

- The prompt is billed as input and costs $0.008.
- The thinking is billed as output and costs $0.06.
- The answer is billed as output and costs $0.01.

Thinking is the largest of the three items, at six times the cost of the written plan that the customer reads.